**Three lines on one day during a pilot**

"Is this a reporting bug?" asks an operations analyst at a retail chain. Her company switched on the combined chat-and-tasks experience for the marketing team's role only, and Tuesday's report now shows Chat, Cowork, and a third entry side by side.

The report is correct. The new unified Claude experience, an Enterprise feature that joins chat and Cowork and is labeled Chat and Cowork unified, counts usage member by member. Usage counts toward it if the member has access at the moment the usage happens.

Because the admin turned it on for some roles first, marketing's activity is filed under Chat and Cowork unified, while colleagues without access still generate Chat and Cowork usage. All three lines can appear on the same day in a rollout like this one.